A newcomer looking for how often an MCP group meets, for how long and why reads a short meeting table in the group's charter. In the sample table, 30 minutes of monthly Office Hours give newcomers and observers open Q&A, while 60-minute Working Sessions, held weekly or biweekly, handle proposal review and technical discussion. Leads choose the real frequency, format and duration. The Model Context Protocol charter template in SEP-2149, created 2025-01-15 and marked Final, places this description of current meetings in the Operations section.